`pulse_compute.py`, the engine of the morning-plant-pulse skill in the Claude for Manufacturing plugin, takes `--exports` and `--out` plus seven optional flags, shown in brackets:

```
python3 -I ../scripts/pulse_compute.py --exports exports --out pulse-output \
  [--day 2026-08-31] [--profile <profile_path>] [--rates <rates_path>] [--diagnoses exports/diagnoses] \
  [--manifest columns.json] [--run-time 2026-09-01T04:10:00-04:00] [--tz America/New_York]
```

`--day` is the production day being asked for. When it is omitted, the engine uses the `Production day` named in the plant context. Failing that, it uses the latest day covered by the plan, output and downtime exports together, and it says which choice it made.